**Q: I've got a session ID from Claude Managed Agents. How do I send it a question and read what comes back? Send first, then listen?**

Use the opposite order: open the event stream first, send the message inside the `with` block, then iterate over the stream. With the Anthropic Python SDK's beta surface:

```python
with client.beta.sessions.events.stream(session.id) as stream:
    client.beta.sessions.events.send(
        session_id=session.id,
        events=[{"type": "user.message", "content": [{"type": "text", "text": question}]}],
    )
    for ev in stream:
        if ev.type == "session.status_terminated":
            break
        if ev.type == "session.status_idle" and ev.stop_reason:
            if ev.stop_reason.type == "end_turn":
                break
```

Your question travels as a `user.message` event whose `content` is a list of text blocks. Each item from `stream` has a `type` to branch on. An agent with custom tools also needs handling for `agent.custom_tool_use` events and the `requires_action` stop reason.